To keep a user from hitting a dead-end profile error in QuickBooks, the profile gets checked and repaired before any P&L (profit and loss) request. The order of calls matters:

```
company-info
quickbooks-profile-info-update
profit_loss_quickbooks_account
```

The middle call is needed when `company-info` reports the industry as "Unknown." In that case Claude asks the user what industry they are in and stores the reply, and the P&L call waits until the profile is updated. This pre-flight validation is prescribed by the content-strategy skill in Anthropic's Small Business plugin.